The Data Analyst plugin in Anthropic's anthropics/knowledge-work-plugins repository includes six skills, each covering one area of analyst practice and listed separately from the plugin's slash commands:

- `sql-queries`
- `data-exploration`
- `data-visualization`
- `statistical-analysis`
- `data-validation`
- `interactive-dashboard-builder`